When applications run on many distributed edge devices, someone has to roll them out, keep them updated and diagnose them when they misbehave. Claude users can do this work with the IronFlock connector, whose listed capabilities include deployment, updates and management of such applications, along with device health monitoring, application troubleshooting and system log analysis.